**Finding out where a Gusto company's hours live**

Hours for a company on Gusto can be in one of three states: recorded as shifts with clock times and breaks (`native`), held as timesheets from a time-tracking partner (`third_party`), or absent from Gusto altogether (`none`), in which case a spreadsheet fills the gap. For a partner timesheet, day-by-day lines come from `get_time_sheet`, a call that rejects native shift ids. To learn which state applies, Anthropic's payroll-prep skill (small-business plugin) first inspects the `source` field returned by `list_time_records`.